Cross-source validation is the reason Tribe AI's Brand Voice plugin says brand discovery works best with two or more connected platforms. With just one platform connected in total, Claude is told to go ahead with discovery after cautioning the user that single-platform results will carry lower confidence scores. That caution is one of the platform coverage rules in the discover-brand skill.